Yoni Assia, CEO of the trading and investing platform etoro, gave this assessment in Anthropic's etoro case study: "We feel Claude has the best taste and decision-making capabilities." The statement is his and his team's opinion. The models that etoro's team selected to write most of its new mobile app were Claude Opus 4.6 and Claude Opus 4.8, working through Claude Code.